**No thinking block when I force a tool**

*Adaptive thinking is on, and I use `tool_choice` to make Claude call a tool. The response opens with the call and no reasoning. Bug?*

That's how the combination works. When `tool_choice` forces a call, the tool call is the first thing in the response, and the response contains no thinking. Adaptive thinking normally lets Claude decide whether to reason on a request, but a forced call goes straight to the tool. Also be aware that some Claude models reject forced tool use altogether.

Thinking blocks can be absent in ordinary tool loops too: Claude may think ahead of the first call, after any result, or never. Write your Messages API handling so that it accepts responses with or without them.